Showing that a new skill helps, and that it does not harm the rest of a shared agent, takes two kinds of measurement. A comparison with and without the skill must produce a better score when the skill is present, and a run of the shared end-to-end eval must show no decline. The skill must also come with an eval of its own, either stored in its folder or linked from there. The CONTRIBUTING-skills.md template in anthropics/single-agent-loop-kit makes all of this a precondition for review.